**Q: I've already connected Datadog to Claude Tag with an API key. Why would I also want the plugin?**

They do different jobs. The connector supplies Claude's credential: with the Datadog API key in place, the API is reachable. The Datadog plugin supplies the know-how, telling Claude which endpoints answer which questions.

In Claude Tag, a plugin is a packaged set of skills, and skills are reusable instructions for working with a particular tool or for following a particular process. Add the plugin in every place where its connector applies, so that Claude gets the credential and the directions for using it together. Sessions in channels where you've added the plugin pick it up automatically, beginning with new threads.